The screen reader mode of a public transit assistant sometimes announces "Status" and then says nothing. The assistant runs on `claude-sonnet-5-6` with thinking `display: "updates"` and the `thinking-display-updates-2026-08-18` beta, so its developer assumed that each note before a tool call would have words.

On the Claude API, a progress update is the `thinking` block in which Claude Sonnet 5.6 leaves a note between tool calls. Such a block can be empty with any `display` value, not only the default `"omitted"`. The correct handling is to show nothing for it: no placeholder, label or announcement.

A JavaScript guard on the response JSON does this, where `announce` is the app's own function:

```javascript
for (const block of response.content) {
  if (block.type === "thinking" && block.thinking) {
    announce(block.thinking);
  }
}
```